**Detecting hidden history edits in an agent harness**

*I suspect my framework is quietly modifying old messages it sends to Claude Fable 5.1. How do I confirm?*

There are two ways. The first uses the Claude API's prefix check, which fails any thinking block whose preceding system prompt, tools or messages have changed. Set `thinking.block_binding.prefix_mismatch_behavior` to `"drop_block"`, so invalid blocks are dropped, run a session, and log `input_transformations`. That setting requires the `thinking-binding-controls-2026-08-01` beta header.

The second is a direct comparison. Record the exact requests your harness sends across a few ordinary turns, then compare each with the next. They should match completely up to the newly appended turns, and any earlier difference is an edit to track down.